A new `anthropic_beta_claude_tag_slack_channel` won't set up, an `anthropic_beta_claude_tag_bundle_target` won't attach its Bundle, and an edit to `model` or any other setting is refused as well. When Terraform applies for Claude Tag hit that pattern, the refusals come from the API itself, which is in beta for Claude Enterprise organizations. Channel removal keeps working, including for channels where Claude is on. This combination is what a restricted compliance configuration produces; zero data retention is an example of one.